Ines, a private equity associate, has inherited a sprawling buyout workbook and doesn't trust its output. Claude for Financial Services can help her in Excel in several ways. Claude can analyze the existing workbook, extract insights from it and review it to help identify formula errors. It can also create a simple, well-structured model to validate the assumptions made in the complex one, which gives Ines a cross-check. If she decides to start fresh, Claude can build financial models including DCF (discounted cash flow), LBO (leveraged buyout) and comparables analyses, generating the formulas and structuring the spreadsheet with proper formatting. Ines should check the result herself, because Excel models from Claude may require manual review and adjustment for complex formulas.